A finance lead at a museum audio-guide company budgets every post-refusal retry at nearly zero, having heard that Claude discounts them. The real bill is higher, and a developer is asked to explain it.

The discount is fallback credit, in beta on the Claude Messages API with the `fallback-credit-2026-07-01` header, and it covers only what the refused request read from the prompt cache. Each model has its own cache, so a retry on another model normally pays to write the conversation again. With the refusal's `fallback_credit_token`, the portion that the first model read from its cache is billed at the read price. The refusal itself and the retry's other tokens are billed as usual.

As an example, take 100,000 cached tokens and a fallback model priced at $5 USD per million input tokens. Caching them again costs $0.625 USD without the token and $0.05 USD with it.